Service account token projection, the mechanism behind Claude API Workload Identity Federation (WIF) on Kubernetes, is native to Kubernetes itself, and every distribution uses it. What varies is the issuer URL. AWS EKS, Google Cloud GKE and Azure AKS have a provider-managed issuer URL. Any other distribution or managed provider uses the URL its cluster reports. SPIRE is the exception: in a cluster that runs it, the issuer is the SPIRE OIDC Discovery Provider rather than the API server, and the WIF with SPIFFE setup applies.